# Timeline: standing up infrastructure for a new fork of the Long-Horizon Coding Agent Demo

`LEARNINGS.md` in Anthropic's archived repository `anthropics/riv2025-long-horizon-coding-agent-demo` contains a checklist for deploying the demo to a new AWS account or GitHub repository. Its infrastructure steps fall into the stages below. `<ACCOUNT_ID>` and `<REGION>` are placeholders for the 12-digit AWS account number and the target region.

**Stage 1: prepare the shell and dependencies.** Clear `AWS_REGION`, or verify that it already holds the target region. Delete `infrastructure/package-lock.json` and regenerate it with `npm install`. Bootstrap CDK, the AWS toolkit that deploys the stack.

```bash
unset AWS_REGION
rm infrastructure/package-lock.json
cd infrastructure && npm install
cdk bootstrap aws://<ACCOUNT_ID>/<REGION>
```

**Stage 2: configure.** Set `AGENT_RUNTIME_ID`, `EXECUTION_ROLE_ARN`, `VPC_ID` and `GITHUB_REPO` in the Makefile or in a `Makefile.local` file.

**Stage 3: first deployment pass.** Deploy with the role name left empty.

```bash
make deploy-infra AGENTCORE_ROLE_NAME=""
```

**Stage 4: create the role.** The AgentCore execution role is created manually, with a Bedrock trust policy.

**Stage 5: second deployment pass.** Run the same target without the override.

```bash
make deploy-infra
```

**Stage 6: fill in permissions.** The checklist then has the deployer attach three inline policies to the execution role: one for ECR (the container registry), one for Bedrock inference profiles and one for CloudWatch Logs. SSM permissions are added as well if the role does not already have them.

The repository was built for the AWS re:Invent 2025 demo and is no longer maintained.